**Getting the content of an organization plugin version in Rust**

*I called retrieve on a plugin version and got a `PluginVersion` back, but I want the content itself as bytes. What am I missing?*

You want `download`, a separate method on the same resource in the Anthropic Rust SDK. Call `client.organization().plugins().versions().download(VersionDownloadParams)`. It sends `GET /v1/organizations/plugins/{plugin_id}/versions/{version}/content`, and awaiting it returns a `ByteStream`.

The two requests differ only in the last path segment. `retrieve(VersionRetrieveParams)` stops at `/versions/{version}` and returns `PluginVersion`, while `download(VersionDownloadParams)` adds `/content` and returns the stream of bytes. In both paths, `{plugin_id}` and `{version}` identify which plugin version you mean.